**Are skill name and description lengths fixed on self-hosted Claude Managed Agents? Ours run long.**

Both limits are configurable on the server. They apply to the `name` and `description` in a skill's `SKILL.md` file.

`skills.max_name_chars` (`CMA_SKILLS__MAX_NAME_CHARS`) sets the longest allowed `name`. It defaults to `64` characters and can go no higher than `255`. `skills.max_description_chars` (`CMA_SKILLS__MAX_DESCRIPTION_CHARS`) sets the longest allowed `description`, with a default of `1024` characters.

A skill with an 80-character name, for instance, exceeds the default and needs `skills.max_name_chars` raised to at least `80`. Make the change in the server's YAML settings file and restart your servers.